A grant-writing assistant for small nonprofits searches funder databases over sessions that run long, and its developer has begun sketching code to trim old turns by hand. The Claude API offers server-side compaction for this, so the shrinking happens on the server instead of in the application.

Compaction is in beta. A request opts in with the beta `compact-2026-01-12` and adds an edit of type `compact_20260112` under `context_management`. The edit's trigger has type `input_tokens`, and its `value` sets the token count; the API accepts nothing below 50,000. With the tool runner in the `anthropic` Python SDK 1.x:

```python
runner = client.beta.messages.tool_runner(
    ...,
    betas=["compact-2026-01-12"],
    context_management={"edits": [{"type": "compact_20260112", "trigger": {"type": "input_tokens", "value": 80_000}}]},
)
```

If the application rebuilds `messages` itself, it appends each full `message.content`, compaction blocks included.